**Keeping a step in the runbook**

While updating an engineering firm's support runbook for Claude for M365, an IT lead reads that Microsoft is removing one of its Office monitoring tools. She is about to delete every step that mentions Office telemetry and have staff rely on screenshots from users.

Two tools with similar names are involved, and only one is going away. Microsoft documents the removal of Office Telemetry Dashboard from Microsoft 365 Apps for enterprise and no longer supports it. The Office Telemetry Log stays: Microsoft Learn says it "isn't being removed and is still available on client devices running Windows." The log can list add-in CPU and runtime error events, so the runbook step remains valid for troubleshooting Claude for M365. It should tell technicians to turn on the `EnableLogging` policy, which is required before events are recorded, and then open `%LOCALAPPDATA%\Microsoft\Office\16.0\Telemetry`.